The accumulate-and-reconcile pattern treats Claude Managed Agents live previews, text fragments streamed during generation, as a scratch buffer keyed by `(event_id, index)`. It has three steps:

1. On `event_start`, create an empty entry for the announced `id`.
2. On each `event_delta`, append `delta.content.text` to the entry at `(event_id, delta.index)` and render the running text.
3. On the buffered `agent.message`, find the preview by `id`, discard what was accumulated, and render the message's content in its place.